**Q: Our Bedrock setup uses a custom base URL. Am I right that the Claude for Microsoft 365 add-in won't work with that when it's managed through the Enterprise Admin Console?**

Correct. The Claude for Microsoft 365 add-in doesn't support custom Bedrock base URLs, and it doesn't support Bedrock Mantle either. Anthropic noted both gaps in its November 20, 2026 changelog entry, which brought Claude for Excel, PowerPoint, Word, and Outlook into the Enterprise Admin Console in beta. Admins can turn on sign-in for the add-in and manage its settings in the console, but those two Bedrock options aren't supported by the add-in.